**I'm new to equity research and have been trying the earnings-reviewer plugin from Anthropic's financial-services repo. When it goes through an earnings call, what is it actually supposed to be picking out?**

Step 4 of the plugin's earnings-analysis skill has Claude listen to the call or read its transcript and note five things. The first is management's tone: confident, cautious or defensive. The second is the topics given emphasis, such as product launches, geographic trends and competition. Analysts' questions come next, read as a sign of what investors are concerned about. Claude also records the guidance provided, meaning the company's own outlook, and whether it was raised, lowered, maintained or introduced. The last item is any surprise or unexpected commentary.